A marketing coordinator at a small museum wants to try out visual ideas for an exhibition launch before paying for finished work. She would like to hear how a working designer handles that early stage with an AI tool, ideally from the person who made the tool.

Anthropic published such an account on July 24, 2026. Its subject is Claude Design, a tool for creating visuals together with Claude, which was in beta on that date. The author is Nate Parrott, a product designer at Anthropic and the person who built Claude Design. His article, titled "How the product designer who built Claude Design uses it to explore ideas before building them," describes how he uses the tool to explore, iterate on and share visual ideas early. The work he covers runs from product prototypes to slide decks and animations.